**How would anyone know that a document came out of `/legal-clinic:draft` and isn't finished?**

A header at the very top says so. Output from the `/legal-clinic:draft` skill in Anthropic's claude-for-legal repository opens with these lines:

```
AI-ASSISTED DRAFT — REQUIRES STUDENT ANALYSIS AND ATTORNEY REVIEW
This is a starting point, not final work product.
Every [VERIFY] and [FACT NEEDED] flag must be resolved before filing.
```

The two flags it names are inline markers in the draft. `[VERIFY]` tags a legal or factual assertion that needs checking, and `[FACT NEEDED]` tags a fact the document requires but the case notes lack. All of them must be resolved before the document is filed.